**How to look up `seedance-2.0-i2v` with the QuickDesign CLI**

Seedance 2.0 Image-to-Video, slug `seedance-2.0-i2v` and called i2v for short, has its own model card in the QuickDesign skill of the anthropics/claude-plugins-community GitHub repository. The card files it under the category `video_generate`, lists the provider as fal or kie, gives it "niche" status, and says it is almost never the right pick for UGC (user-generated content) video. The steps below follow that card.

**1. Confirm that the model is permitted.** The skill lets Claude use i2v in two cases only. Either the user has asked for it by name, as in "use i2v", or the reference-to-video model `seedance-2.0-r2v` (R2V) is unavailable or inactive in the model registry. The registry is checked with this command:

```bash
quickdesign video models
```

**2. Read the registry entry.** Piping the model list through `jq` keeps only the record whose slug matches:

```bash
quickdesign video models | jq '.data[] | select(.slug=="seedance-2.0-i2v")'
```

**3. Check the cost.** The card gives this command for the purpose:

```bash
quickdesign cost seedance-2.0-i2v -d 12 -r 1080p
```

**4. Compare the output options with R2V.** The card reports that the two models share a duration grid of 4–15 seconds, along with the same resolutions and aspect ratios. It also says that i2v supports native audio but lacks any voice continuity primitive.